**Allow web search**, an organization setting on the Claude Console's Capabilities page, began applying to Claude Managed Agents sessions on October 6, 2026. The organization's web search domain restrictions, set on the same page, followed on October 14, 2026. With those in force, an agent received only the search results permitted by both the organization's domain restrictions and the `allowed_domains` or `blocked_domains` list on its `web_search` tool.